The Rust SDK for the Claude API does not support client-side `compaction_control`, the parameter that makes an SDK replace a long message history with a generated summary. Client-side compaction is part of an SDK's tool runner helper, and the Rust SDK has no tool runner. Rust developers who need compaction should use server-side compaction at a token threshold, which runs on Anthropic's servers.